# Choosing a Scope for Tracing Settings in the Anthropic Python SDK

OpenTelemetry settings for Claude API calls can be applied at different breadths. Decide how far a change should reach, then pick the matching mechanism. Here `provider` stands for an OpenTelemetry `TracerProvider`.

| Goal | Reach | Code |
|---|---|---|
| Let a plain client use a registered provider | Registered provider | `trace.set_tracer_provider(provider)`, then `Anthropic()` |
| Point a client at a specific provider | One client | `Anthropic(open_telemetry={"tracer_provider": provider})` |
| Turn spans off | One client | `Anthropic(open_telemetry=False)` |
| Set a conversation ID | One request | `client.with_options(open_telemetry=...)` |

The first two rows are alternative ways for a client to obtain its tracer provider. The third row applies only to the client constructed with `False`.

The last row needs the most care. `with_options()` returns a copy of the client, and chaining `.messages.create(...)` onto the copy confines `conversation_id` to that request. The value you pass becomes the entire `open_telemetry` option of the copy, with no merging. Passing `{"conversation_id": "conv_42"}` alone would discard settings such as `tracer_provider` and `traces`. To keep them, read the current configuration from `client.open_telemetry` and spread it into the new dict:

```python
message = client.with_options(
    open_telemetry={**client.open_telemetry, "conversation_id": "conv_42"}
).messages.create(
    model="claude-opus-5-6",
    max_tokens=1024,
    messages=[{"role": "user", "content": "Hello, Claude"}],
)
```

The same `{**client.open_telemetry, ...}` form serves whenever one tracing setting should change and the others should stay.